The value `experimental-claude-tag-2026-10-21` is always present in the `anthropic-beta` header when the Anthropic Terraform provider looks up a Claude Tag Bundle through `anthropic_beta_claude_tag_bundle`. The provider-level `betas` values are sent as well. A configuration that needs further values in that header for this data source lists them as strings in the data source's own optional argument, also named `betas`, whose type is List of String.